**Q: My agent on the Claude API has to finish inside a minute. Can I just put "you have 60 seconds" in the system prompt and trust it to keep track?**

A one-time instruction gives it nothing to track with. A Claude model such as Opus 5.5, Sonnet 5.5 or Haiku 5.5 has no clock of its own, so it can't innately tell one second from ten minutes. Supply the time yourself: before each request in the loop, add the elapsed time against the limit to the end of the newest user message, in a form like `elapsed 12s / 60s`. The model then paces its work to that limit and usually finishes well before it. "Usually" isn't a guarantee, so also define a timeout in your own code for the cases where the model doesn't respect the clock.